**Q: I'm starting on a Zoom Phone integration. Which calls let me create, view, edit and remove phone sites?**

The Zoom Phone API reference (`skills/rest-api/references/phone.md`) in the partner-built Zoom plugin of the anthropics/knowledge-work-plugins repository lists five operations that act on sites themselves. Two use the collection path, and three use the path for one site, identified by `{siteId}`. The name after each path is its operation ID.

```
GET    /phone/sites            listPhoneSites
POST   /phone/sites            createPhoneSite
GET    /phone/sites/{siteId}   getASite
PATCH  /phone/sites/{siteId}   updateSiteDetails
DELETE /phone/sites/{siteId}   deletePhoneSite
```

In order, these list phone sites, create one, get a site's details, update those details and delete the site. All paths are relative to the base URL `https://api.zoom.us/v2`.